Having set a rate limit for a Claude Platform workspace, an admin might look on that Claude Console page for a way to cap the workspace's cost as well. That control is elsewhere. The cap on cost is the workspace's spend limit, and the Console has spend limits and rate limits configured on different pages.